The `ANTHROPIC_API_KEY` environment variable can override a customer's OAuth access token in Claude Platform Linked billing (beta). Two kinds of client send the key instead of the token: the `ant` CLI, and an Anthropic SDK client that reads its token from `ANTHROPIC_AUTH_TOKEN`. Anthropic can then bill you for a request that was meant for the customer. Unset the variable everywhere a customer's access token is in use.